# Worked example: adding `examples/hello.ts` to anthropic-sdk-typescript

Suppose a contributor wants to add a small example called `hello` to the repository for the Anthropic SDK for TypeScript, anthropics/anthropic-sdk-typescript. Most of the SDK comes from a code generator, but that generator never touches `examples/` (or `src/lib/`), so files in `examples/` can be edited or added freely.

On a new clone, the contributor first prepares the repository. These commands install every required dependency and write the build output to `dist/`:

```sh
$ pnpm install
$ pnpm build
```

Next comes the file `examples/hello.ts`, which carries the shebang, the line naming the program that runs the script. The ellipsis stands for the example's own code.

```ts
#!/usr/bin/env node
…
```

The contributor then marks the file executable, builds, and runs it against the API:

```sh
$ chmod +x examples/hello.ts
$ pnpm build
$ node examples/hello.ts
```

Two details explain this sequence. The build precedes the run because an example imports the package by name, `@anthropic-ai/sdk`, and that name resolves to the built output. The last line hands a `.ts` file straight to `node` because Node.js 22.18 or later runs TypeScript files directly. Any other example follows the same pattern, with its own name in place of `hello` in `examples/<your-example>.ts`.